To see a signed-in user's exchange balances, Claude has the tool `revx_get_balances`. Working and finished orders are covered by `revx_get_active_orders` and `revx_get_historical_orders`, while inspecting one order and its fills falls to `revx_get_order` and `revx_get_order_fills`. All five tools belong to the Revolut X plugin in the Claude marketplace, which reads orders but does not place, replace or cancel them.